A freelance developer builds a wine-label copywriter for one client and other tools for the rest. Her shell startup file exports her own API key and a custom base URL. For the winery's `ant` commands she has been opening a scrubbed terminal each time so that a saved profile, a named configuration file, takes effect.

The latest version of the `ant` CLI removes that chore. When a profile is passed on the command line, as in `--profile winery`, API requests ignore `ANTHROPIC_API_KEY`, `ANTHROPIC_AUTH_TOKEN` and `ANTHROPIC_BASE_URL`.

The flag is an exception to the Anthropic SDK's credential order. In that order the two credential variables rank second and `ANTHROPIC_PROFILE` ranks third, so exporting `ANTHROPIC_PROFILE=winery` beside her key would leave the key in charge. She should confirm that `ant` is on its latest version before relying on the flag.